A language-learning app's developer wants to watch an assistant build a flashcard file step by step instead of waiting in silence. Her draft sends the request and afterward starts listening, and she wants to confirm that order.

With Claude Managed Agents (beta), the order is the reverse. A session, the running agent instance, exchanges events with the application. The Python pattern opens the event stream first, sends the user message once the stream is open, and then loops over events by type. Given an `Anthropic()` client and an existing `session`:

```python
with client.beta.sessions.events.stream(session.id) as stream:
    client.beta.sessions.events.send(
        session.id,
        events=[{
            "type": "user.message",
            "content": [{"type": "text", "text": "Write 20 Spanish flashcards to cards.txt"}],
        }],
    )

    for event in stream:
        match event.type:
            case "agent.tool_use":
                print(event.name)
            case "session.status_idle":
                break
```

The send call lives inside the `with` block, ahead of `for event in stream:`, and `event.type` decides how each event is handled.